**Reusing a prompt that worked**

Once a metrics pull from analytics dashboards returns what the team needs, the same workflow can be kept for later. There are two ways to run it again: set a schedule for its next run, or type "/" and pick it to start it by hand. Claude in Chrome, the browser extension open to paid plan users, calls this saved workflow a shortcut, and the shortcut icon beneath a successful prompt saves it.